# Worked example: how fallback entries become retries

The beta refusal fallback middleware in the Claude SDKs retries a refused Create a Message request using the entries of a fallback list. Consider a non-streaming request that sets `speed` and `thinking: {"type": "adaptive"}`, with this list:

```json
[
  {"model": "claude-opus-5-5", "speed": null},
  {"model": "claude-opus-5"}
]
```

**First retry.** The middleware takes the original request and applies entry one. `model` has a value, so it replaces the original model. `speed` is `null`, so the field is removed. The entry doesn't mention `thinking`, so adaptive thinking carries over.

**Second retry.** If that attempt is refused too, the middleware returns to the original request and applies entry two alone. The original `speed` is back, because the removal belonged to entry one and entries don't accumulate. An entry's `output_config` follows the same replace, remove and keep rules, evaluated one subfield at a time.

The middleware makes no attempt to fit settings to the new model. Should a fallback model not support the inherited `speed` or effort level, the retry gets that model's 400 error, and the remedy is to set the value on that entry. There is a single exception: `thinking: {"type": "between_tools"}` goes out as `disabled`, unless the entry's own `thinking` applies.

Had the original request omitted `thinking`, each retry would use the default of the model it names. On Claude Opus 4.8 that default is no thinking, which is why a request that should keep thinking sends `{"type": "adaptive"}` explicitly.

Streaming narrows these rules in TypeScript, C#, Java and Ruby, where only an entry's `model` and `speed` apply. Python, Go and PHP apply all entry fields on streams.